IPv6 access to the internet and access to node-level DNS, for example NodeLocal DNSCache, each prevent sandboxes from starting in certain Kubernetes deployments of self-hosted Claude Managed Agents. An operator upgrading from 0.16.0 or earlier can find these routes by running the startup checks manually and should close whichever is open. The deployments affected are those with `egress.mode` set to `gateway` or `closed`.